Live artifacts in Claude Desktop on third-party (3P) are interactive pages that Claude saves on the device. In version 20.10192.0 or later, Claude can also make and change them in Code sessions that run on the user's computer, including live artifacts that a chat or task made. In **Manual** mode, Claude asks before it makes a live artifact in a Code session, and before it first changes one that it hasn't saved in that session.